A small studio builds a tool that drafts long product catalogs for furniture retailers. The drafts from Claude Opus 5.5 read well, but shop owners sit waiting while pages of text come out. The developer considers moving to a different model and worries that the writing would change.

Fast mode on Claude Platform addresses this without a model swap. It runs the same model with a faster inference configuration, so Claude Opus 5.5 keeps the intelligence and capabilities it has at standard speed. What changes is throughput: fast mode produces up to 2.5x higher output tokens per second than standard speed. The trade-off is cost, because fast mode carries premium pricing. To opt in through the Messages API, the studio keeps `claude-opus-5-5` as the model and adds `speed: "fast"` to the request.